**I assumed only the host has to enter immersive mode in a Zoom Layers API app, and everyone else just sees the result. Is that right?**

That assumption is mistaken. The Immersive Experiences guide in the Zoom plugin, a partner-built Claude plugin in Anthropic's knowledge-work-plugins repository, states that all participants must be in immersive mode and rendering the same layout. Immersive mode is the view in which an app's custom layout replaces the standard Zoom gallery view. The host's usual role is control: the host typically decides on layout changes and broadcasts them to everyone else. That broadcast goes through the developer's own backend, and the guide names Socket.io and WebSocket for it.